Tightening a task budget on the Claude API buys efficiency and pays for it in pass rate. A task budget is the advisory token figure that the model sees and paces itself by (beta, streaming required, not on every current model). In Anthropic's coding measurements, pass rate slipped a few points as the budget shrank, while cost per task dropped by a much larger share. The penalty is not constant: it grows the tighter the budget gets. At very tight values, the model can show refusal-like behavior. These results are directional and need checking on the actual workload.